**Storage webhook from Anthropic gives a bucket ID but no workspaces. How do I see who's affected?**

The `external_storage.failed` event (organization webhooks, beta, Claude API) doesn't list workspaces, so you match them yourself with the Admin API.

1. List your organization's workspaces, passing `include_default=true` and sending the `anthropic-beta: efs-2026-10-01` header.
2. In each workspace, inspect the `external_storage_id` fields found under `inference_data_privacy`.
3. Pick out the workspaces where one of those fields holds the failed bucket's ID.

The ID to search for is the event's `data.id`, which identifies your customer-owned storage bucket and begins with `estrg_`, for example `estrg_01SDCCSbTxrXDpWc1phhtcfK`.